Board game rulebooks run to dozens of pages, and a small publisher's translation tool streams each one from Claude Opus 4.5. Its retry logic starts over after any failure, even when most of the rulebook had already arrived.

Starting over is avoidable here. With Claude 4.5 models and earlier, a streaming Messages API request that was cut off by network issues, a timeout or another error can be resumed from where it stopped, which saves re-processing the entire response. The tool keeps the text it received, sends a new request with that text as the beginning of a new assistant message, and streams the rest.

Some limits apply. Only text can be picked up midway, since tool use and thinking blocks cannot be partially recovered. A stream with structured outputs or strict tools must be discarded and re-sent. Claude 4.6 and later models take the partial text in a user message instead.